Automatic caching and explicit cache breakpoints are two ways to reach one caching infrastructure on the Claude API. The first is a top-level `cache_control` field, the second is `cache_control` on individual content blocks. Four things therefore carry over unchanged to automatic caching: pricing, minimum token thresholds, context ordering requirements, and the 20-block lookback window, which limits how many positions the system checks when searching backward for a matching cache entry.